**Lots of HTTPS services, no appetite for writing a tool per service. Can I add auth headers to agent traffic generically?**

You can, with a TLS-terminating proxy. In a Claude Code or Agent SDK deployment, that is what modifying HTTPS traffic to arbitrary services takes if you skip custom tools. This kind of proxy decrypts the agent's traffic, inspects or modifies it, and re-encrypts it before forwarding the request to its destination. An ordinary proxy sees only an encrypted tunnel and cannot alter what is inside.

The benefit is breadth: it handles any HTTP-based service with no custom tool to write. The price is extra complexity in certificate management, since the agent has to trust the proxy's certificates through a CA certificate installed in its trust store.